The Claude app can transform the data in a comparison spreadsheet into a PowerPoint presentation for group decision-making. After Claude has built a spreadsheet of travel destinations, the user continues the conversation with a request such as: "Create a PowerPoint presentation from this analysis—one slide per destination with key stats, images, and pros/cons." The prompt can also say who the audience is, for example a family deciding on a trip together.